Omar made a small menu-planning app for his catering business with the TypeScript Agent SDK. One morning it stops launching Claude Code although nothing in his code changed, and reinstalling doesn't help.

If updated Consumer Terms are waiting for the signed-in user, `startup_failure_reason` on the result message says so, on Agent SDK v0.3.334 or later. There are two values, and they call for different actions. `consumer_terms_review_in_terminal` means the user needs to run `claude` in a terminal to review the updated Consumer Terms. `consumer_terms_accept_on_web` means the user needs to accept them at the claude.ai URL found in the result's `errors` array.

Omar's app can print the terminal instruction for the first value and show the link from `errors` for the second. Setting `CLAUDE_CODE_STARTUP_FAILURE_RESULTS` to `1` in the `env` option makes the result arrive for every reason.